Someone who wants Claude to help with a business or marketing proposal, a contract draft or a client document, and then prepare it for e-signature, can find a plugin for that work in the Claude marketplace. According to its listing, the same plugin works out where signature fields go and in what order people sign, looks over PDFs after they are signed, and flags cases where eIDAS requirements call for a closer look. Automations.app makes it, and it is listed as "Proposal & eSign Proposals - Automations.app".